**What stands behind `/my-first-plugin:hello` in Claude Code**

Typing `/my-first-plugin:hello` in a Claude Code session that has the plugin loaded makes Claude reply with a greeting. The instructions come from a directory made with `mkdir -p my-first-plugin/skills/hello`, since each plugin skill gets a directory under `skills/`. The file placed in it opens with frontmatter and ends with the instructions:

```markdown
---
name: hello
description: Greet the user with a friendly message
disable-model-invocation: true
---

Greet the user warmly and ask how you can help them today.
```

This file is named `SKILL.md`.